Picking an annotation for a Java class used with Claude structured outputs starts from what you want to change in the schema. To describe something, or to add or drop a property, use Jackson Databind annotations. To constrain a type, as in `@ArraySchema(minItems = 1)` on a list or `@Schema(format = "date")` on a string, use Swagger Core (OpenAPI 3). The Claude Java SDK accepts both on one class, and if they set the same schema field, the Jackson annotation takes precedence.